**Q: Before I add AdWhispr Ads to Claude, I'd like to see the actual tool names. Leaving aside ad accounts and campaign launches, what does it expose for brands, products and research?**

Setting aside its account and campaign tools, the AdWhispr Ads plugin for Claude lists twelve, which sort into groups by name. Five concern research and briefs: `find_competitors`, `compare_brands`, `get_brand_ads`, `get_brand_stats`, and `generate_brief`. Three more are brand tools, namely `add_brand`, `get_my_brand`, and `clear_my_brand`. Products have `add_product`, `list_my_products`, and `remove_product`. The twelfth, `list_my_creatives`, is named for the user's own creatives.